Between customer calls, the founder of a used-car pricing assistant glances at the chat where an agent is tuning his Claude API app. The latest message is three lines long, and he wonders where the full analysis went.

In the `/claude-api hillclimb` workflow, which improves a Claude-powered app in rounds against a fixed eval (a scored set of test cases), the brevity is intended. One concise update per round is enough: what ran, the score, what will be tried next, and a path or link to open. The agent does not narrate its steps, the files it writes or its internal bookkeeping unless the user asks.

The detailed results live in two files, `report.html` and `narrative.md`. The HTML report is regenerated after each eval run finishes, so the founder opens the path from the latest update whenever he wants more.